The managing partner of a small architecture studio has money for one more salary and three candidates for where to spend it. He has the human-resources plugin from Anthropic's knowledge-work-plugins repository installed and wonders what to type to get help with the decision.

Ordinary words are enough, because the plugin's skills are domain knowledge that Claude uses automatically when relevant. The one he needs is org-planning, which handles headcount planning, org design and team structure optimization. Its trigger phrases are "org planning", "headcount plan", "team structure", "reorg" and "who should we hire next". The last one is exactly his question.

An exact phrase is not required. The org-planning skill also applies when the user is thinking about team size, reporting structure or organizational design, so a message asking how large each project group should be falls within its triggers too.